Outbound traffic at Lena's game studio is denied unless a destination is on a list. She is adding the VM for the self-hosted Agent Proxy (public beta), which carries the Anthropic API calls of her self-hosted Claude Code runners, and wants the list right the first time.

Her allowlist has to include every one of the proxy's outbound paths: each host and port that sessions call, including the Anthropic hosts allowed by default; DNS; the OS update mirrors; `claude.ai`; `downloads.claude.ai`; any cloud services the proxy uses; and the Anthropic API on port 443.

Two entries are handled differently. The Anthropic API needs a direct route, so Lena lists the API's inbound addresses. `claude.ai` and `downloads.claude.ai` install and update the proxy's own Claude Code, and for those two she uses a firewall that matches host names.